**If you know prompt caching: how the thinking prefix check differs**

Developers who have tuned prompt caching on Claude Platform already watch for changes early in a request. The prefix check asks for similar discipline. It applies to requests that send thinking blocks back to a model with preserved thinking, such as Claude Fable 5.2 or Claude Haiku 5.5, and it compares the `system`, `tools` and earlier messages that stood before each block.

| | Prompt caching | Prefix check |
| --- | --- | --- |
| Effect of a change | The request misses the cache | The thinking after the change becomes invalid |

Because the penalty is invalid thinking, several familiar practices need a second look.

**A date in the system prompt.** When midnight passes, the date changes, the thinking already in the conversation becomes invalid, and the next request can fail. Leave the system prompt as first written and give the new date in a message appended at the end.

**Compacting the history.** Suppose your code replaces the first twenty turns with its own summary and keeps the last four untouched. The thinking in those four turns now follows content that differs from what Claude reasoned about. The same is true of trimming or collapsing old turns. Either have the API write the summary, or strip the thinking from the turns that remain.

**Filtering blocks that look useless.** Skipping a thinking block because its text is empty is a cause of failed checks. Each assistant turn should go back exactly as the API returned it.

**Restoring a session.** Rebuilding a saved conversation can also fail the check. Like the empty-block case, it has a fix of its own, separate from the fixes for dates and summaries.